**Q: I juggle sessions across several project folders. Can agent view sort them by folder rather than by status?**

Yes. Press `Ctrl+S` in Claude Code's agent view and the list groups by directory instead of by state. The choice persists across runs, so you don't need to press it every time you launch `claude agents`.

You still see each session's state in this layout. Because the group headers no longer name it, each row's summary begins with the state as a colored word, for example `Needs input · double jump or wall climb?`. Agent view is a research preview, so the shortcut and layout may change.